After a chat with Claude ends, a user can keep changing the app Claude built, correct problems on their own and read its logic written out as plain-language steps, all without code. This is possible, by the company's own account, because whatever Claude creates through the beta Bubble MCP remains visible and editable in the editor of Bubble, which calls itself a fully visual app builder.